After Chen tidied the script that launches Claude Code on his firm's servers so that it builds a fresh environment from a short list of variables, users reported that files they attach to a session no longer download. No error explains why.

The list is missing `CLAUDE_SESSION_INGRESS_TOKEN_FILE`. In Claude Code self-hosted environments, a public beta on Team and Enterprise plans, the runner sets this variable for the wrapper, the script it starts in place of the Claude Code binary. It holds the absolute path to a per-session file containing the current session JWT, and that file stays fresh across token refreshes. Shell subprocesses read it for their `Authorization` header when they download attachments that the user added.

A wrapper that rebuilds the child's environment must carry the variable over, or attachment downloads silently stop working. Chen can add it to his list, or leave the environment intact and end with `exec "$CLAUDE_RUNNER_CLAUDE_BIN" "$@"`, which preserves it automatically.